**Q: Claude Duet: new chat per task, like usual?**

No. Claude Duet, the app from Anthropic where Claude acts as a proactive agent, uses a single ongoing thread. You can write in that thread by typing or use your voice. Small and large work share the same starting point, so a quick reply and a project that runs for a week both begin there. The direction of contact is also different from an ordinary conversation: Claude Duet comes to you first. It sends a short brief each morning on the most important items across your connected apps, and during the day it messages you only when something needs your attention.